**Q: We run several teams under one Claude API organization. If I give a team's workspace its own input-token limit, that takes over from the organization's limit for that workspace, doesn't it?**

No, the workspace limit does not replace the organization's limit. In the Claude API's beta workspace rate limits, a workspace limit of type `input_tokens_per_minute` or `input_tokens_per_minute_cache_aware` applies alongside the organization's limit, not in place of it. Both limits are in effect for that workspace.

The two limits may also count differently. `input_tokens_per_minute` includes cache reads in its count, `input_tokens_per_minute_cache_aware` leaves them out, and on current models the organization's input-token limit usually has the cache-aware type.